# What a session cursor remembers in Claude Managed Agents

`GET /v1/sessions` returns Claude Managed Agents (beta) sessions one page at a time, and `limit` decides how many fit on a page. Movement between pages relies on cursors, which are opaque values that you hand back as the `page` parameter. A response's `next_page` leads forward and is `null` once results run out. Its `prev_page` leads backward and is `null` on the opening page.

Sorting is by creation time. The `order` parameter accepts `asc` or `desc`, and leaving it out gives `desc`, so the most recently created sessions come first.

A cursor carries the `order` of the request that issued it. Suppose a client loads one page with the default sort and then sends that page's `next_page` together with `order=asc`. The API answers with a 400 error. It does the same when a `created_at` filter is altered so that the cursor's position falls outside it. Everything else may vary from one request to the next, including `limit` and the remaining filters.

This Python SDK example steps forward once and then back:

```python
first_page = client.beta.sessions.list(limit=1, agent_id=agent.id)
second_page = client.beta.sessions.list(
    limit=1, agent_id=agent.id, page=first_page.next_page
)
previous_page = client.beta.sessions.list(
    limit=1, agent_id=agent.id, page=second_page.prev_page
)
for listed_session in previous_page.data:
    print(f"{listed_session.id}: {listed_session.status}")
```

Each page holds its sessions in `.data`, and a `null` cursor shows up as `None`. Code that only moves forward can skip the cursors and loop over the page object itself.